**`allowedEgressHosts` versus the perimeter firewall**

`allowedEgressHosts` is the egress allowlist that Claude Desktop on third-party (3P) checks before Web Fetch, its built-in URL retrieval tool, sends a request from the Claude tab. It isn't the only layer. The organization's perimeter firewall sits outside it and is separate from it, so listing a host in `allowedEgressHosts` doesn't make the host reachable when the corporate network blocks it.